`PreModelSwitch` is a Claude Code hook event that fires before Claude Code applies a model switch requested by the user or by a client, and a hook on it can block the switch. `PostModelSwitch` fires after the session's model changes. It also covers changes that Claude Code makes on its own, such as restoring the model when a session is resumed. Hooks are user-defined handlers that run automatically at these points.